**What kind of MCP server can Claude Platform on AWS talk to? Ours only answers on our internal network.**

Only MCP (Model Context Protocol) servers that are exposed over the public internet are supported on Claude Platform on AWS. A server that answers only on an internal network falls outside that rule, and MCP tunnels can't bridge the gap, because tunnels are among the capabilities not currently available on this platform.

This is one of the places where Claude Platform on AWS, which Anthropic operates and you access through your AWS account, departs from its otherwise full parity with the first-party Claude API. To use your MCP server with the platform today, you have to expose it over the public internet.